Hana, a frontend developer, launches Claude Code with `claude --add-dir ../shared` so that she can adjust a utility in the shared package. Claude picks up the shared package's release skill without trouble, but it names functions in a style that the package's CLAUDE.md forbids. She starts pasting those instructions into each prompt.

What she sees matches the default. A directory added with the `--add-dir` flag or the `/add-dir` command loads its skills. Its CLAUDE.md and `.claude/rules/` files load only when the `CLAUDE_CODE_ADDITIONAL_DIRECTORIES_CLAUDE_MD` environment variable is set, so without the variable Claude has the skills and the file access but lacks the written conventions.

Hana can stop pasting and launch this way:

```bash
CLAUDE_CODE_ADDITIONAL_DIRECTORIES_CLAUDE_MD=1 claude --add-dir ../shared
```

The shared package's CLAUDE.md and rules files now load along with its skills.